**Q: I starred an old session in the Code tab of Claude Desktop so it would stick around. Our org has the HIPAA configuration. It's safe from cleanup, right?**

No, a star doesn't protect it. With the HIPAA configuration applied, Claude Desktop can delete local Code tab sessions that have been inactive for longer than `cleanupPeriodDays`, and starred sessions are included. The deletion happens only under certain conditions: Claude Desktop must be running, online, and signed in to your organization as the developer who owns the sessions. Administrators should note the other side of this. On a computer where the app is closed, offline, or signed in as someone else, Claude Desktop doesn't delete those sessions.